**Linking a customer you already track**

A developer adopting Linked billing (beta; bills Claude API requests to a customer's organization) may already keep a record for each customer in their own Claude organization. Such a record can be reused for the link. Its ID stays the same afterward, and so does the usage history attached to it. The exception is an archived record, which can't be linked. On Claude Platform these customer records are called user profiles.